Mid-Ohio Food Collective, Ohio's largest food bank, has a recurring research environment built on the Claude Developer Platform. According to Anthropic's case study, the environment keeps the Food Collective's leadership current on four kinds of trends: agricultural, economic, regulatory and environmental. It is listed alongside the organization's other work with Claude, most of which concerns FreshTrak, its software platform for pantries and food banks.